**How much can reasoning add to one Claude Opus 5.5 request?**

*I've always budgeted around prompt size. Does thinking really change the picture?*

It can dominate. Claude Opus 5.5 costs $4 per million input tokens and $20 per million output tokens in USD, and thinking is billed as output. Consider one request:

- A 2,000-token prompt, billed as input: $0.008
- 3,000 tokens of thinking, billed as output: $0.06
- A 500-token answer, billed as output: $0.01

The total is $0.078, and thinking makes up $0.06 of it, well above the prompt and answer combined. The cost continues into the next turn as well: those 3,000 thinking tokens come back as input, alongside the original prompt and the answer.